Will a checkpoint saved under an older signing key still verify after Anthropic introduces a new key for an Access Transparency log? In a planned rotation, yes. The older public key remains available, and the replacement is published ahead of its first signature. Both appear in the response of the verifier keys endpoint, which belongs to the beta transparency log on Claude Platform and lists the public keys that sign checkpoints, the log's signed statements of size and root hash.